**Q: What happens if I run `claude attach` on a session that's in the middle of restarting?**

It waits, up to a limit. Claude Code v2.1.205 changed `claude attach` to wait up to about 60 seconds for a session that's restarting, showing a status line that names why, instead of failing.

```bash
claude attach <id>
```

Attaching enters the full conversation of a background session, one that keeps running without a terminal. A later release, v2.1.210, also made the command wait while the background service is starting or reconnecting instead of failing with a `job not found` or `still starting` error. Background sessions are listed in agent view (`claude agents`), which is in research preview.